Adding an unlisted MCP server through a session update is no way around the host allowlist in Claude Managed Agents (beta). Under `limited` networking with `allow_mcp_servers` off, session creation fails if a server's host is missing from `allowed_hosts`, and an update faces that identical test whenever it changes `mcp_servers` (Java, PHP: `mcpServers`; C#: `McpServers`; Go: `MCPServers`). For a server you operate or trust, list its host in the environment.